`list_cost` and `active_seconds` are the two cost-related values that a Claude Managed Agents `session.usage` event reports next to its cumulative token totals. The first has the shape `{amount, currency}` and is rounded to the nearest cent. The second is the time figure on which runtime cost is priced. When several threads are active concurrently, `active_seconds` counts the overlapping time once instead of once per thread.